The owner of a small catering company has an office manager who works in a browser, a driver with an iPhone and a chef with an Android phone. He worries that serving all three means maintaining three separate systems behind the scenes.

For apps built on Bubble, the visual app builder, the web app and the iOS and Android apps share one backend. The backend is the part of an app that runs behind the screens people see. The caterer's three versions would therefore sit on the same backend rather than on one each. Bubble's listing in the Claude marketplace states this in describing the Bubble MCP, a beta connection that lets Claude build web and native mobile apps on Bubble from the user's description of the screens and logic.